**Briefing for team leads and department rollouts: Anthropic's "Claude Cowork in an Hour: Where do I start?"**

**Audience.** People who are introducing Claude Cowork to their department are among the viewers Anthropic names for this webinar, alongside team leads and individual contributors. Job title is not the common thread. The session is for anyone who can already get into Claude Cowork but has not worked out what to use it for, someone who has moved beyond "what is this" and stopped at "what now."

**The problem it addresses.** Anthropic's description of the webinar explains why such users come to a halt. It says Claude Cowork is not hard to use. What stops people is breadth: hearing that "it can do anything" gives little to act on when many items are due at once and nobody knows which to pass along first. The description calls the webinar the session for that moment.

**Connecting real work.** One topic on the agenda is how to give Claude access to a person's actual work. Drive, email and Slack are the places named. Anthropic gives the reason plainly: with that access, Claude works from real context and is not guessing.

**What a colleague should take away.** According to Anthropic, a viewer leaves with a simple way to look at their own to-do list and know what goes to Claude Cowork next, and knows how to run a first real task by the end of the hour.